**`is_output` on an `s3_mount` resource (Claude Managed Agents on Amazon Bedrock, beta)**

`is_output` is an optional boolean that marks a mounted S3 folder as the place where the agent writes finished work. If it is true, the model is told to put finished work there. The default is false, which null also selects. It needs `mount_as` to be `read_write`.

```json
{
  "type": "s3_mount",
  "mount_as": "read_write",
  "mount_path": "/mnt/output",
  "region": "us-east-1",
  "s3_uri": "s3://my-bucket/output/",
  "is_output": true
}
```